After an Org Admin or Tenant Admin of Claude for Government Desktop clicks "Support" at the bottom of the Claude for Government admin portal, a help center article opens. In the lower right corner of that article is a messenger icon. The step that actually starts the process with Anthropic Support comes next: clicking "Send us a message". Only those two admin roles have this route, and admins should keep sensitive information out of anything they tell the AI support bot.